Eight GiB of combined Git uploads and downloads is what one self-hosted Claude Managed Agents server carries for a session by default, after which further Git requests from that session get a `403`. The tally isn't a lifetime total, because it starts over at zero whenever a sandbox picks the session up. Operators adjust the allowance in bytes with `git.max_session_transfer_bytes` (`CMA_GIT__MAX_SESSION_TRANSFER_BYTES`), whose default is written `8589934592`. Setting `0` means unlimited, and otherwise `1048576` is the lowest value allowed.